Agent Proxy completes each call in Claude Tag's Federated agent access once your side has accepted the identity token. Acceptance differs by connection type: a gateway verifies the token directly, AWS or Google Cloud exchanges it for a short-lived cloud credential, and an authorization server exchanges it for an access token. Agent Proxy attaches the result to Claude's request and forwards it. For AWS, it signs the request with the credential instead.